A woman who runs a small gardening blog has written a long guide on pruning fruit trees, and before publishing it she wants to know how it would hold up against the standards Google sets out for people who rate search results. She uses Claude and wonders whether an add-on exists for that kind of check.

Search Quality Rater fits her question. It is a plugin listed in the Claude plugin marketplace, made by Devkind, and its listing carries the label "Anthropic verified". Its stated purpose is to evaluate content against Google's Search Quality Rater Guidelines, which is the yardstick she has in mind. She can find the listing at https://claude.com/marketplace/plugins/search-quality-rater, where the maker is shown as Devkind.